**Q: How do I get rid of a vault through the Claude API? I can't tell which HTTP verb it wants.**

Use `DELETE`. The Delete a Vault endpoint in the Claude API is `DELETE /v1/vaults/{vault_id}`, where `{vault_id}` is the identifier of the vault you want removed. The endpoint is part of the beta API, and the documented examples send the header `anthropic-beta: managed-agents-2026-04-01`, so include it in your request.

```bash
curl https://api.anthropic.com/v1/vaults/$VAULT_ID \
    -X DELETE \
    -H 'anthropic-version: 2026-10-21' \
    -H 'anthropic-beta: managed-agents-2026-04-01' \
    -H "Authorization: Bearer $ANTHROPIC_API_KEY"
```

If the call succeeds, the response is a confirmation object whose `type` is `"vault_deleted"`.